**Keeping Salesforce reads and writes apart**

Reading from Salesforce and writing to it use different tools in Anthropic's small-business plugin. Counts, SOQL queries and searches go through `dispatch_readonly`. Owner-approved writes alone go through `dispatch`, which applies the access of the signed-in user. Before either, Claude states the goal in plain words to `discover`, picks from the ranked operations, and reads the parameters with `describe`; the plugin forbids a `dispatch` of anything not described, or of a read. Deletion is not available. These tools belong to Salesforce's Headless 360 server, an owner-added custom connector with an address per org.